Creating, updating or deleting a Zoom Contact Center disposition, or doing any of those three things to a disposition set, falls under a single classic OAuth scope. The Zoom plugin for Claude, kept under `partner-built/zoom-plugin` in anthropics/knowledge-work-plugins, records the mapping in `skills/oauth/references/classic-scopes.md`, which cites developers.zoom.us/docs/integrations/oauth-scopes/ as its origin. All six of these APIs are grouped there under `contact_center_disposition:write:admin`, whose description reads "Manage your contact center disposition information".